Version 0.109.0 is the threshold to check when the analyst's answers show up without streaming. An SDK in `node_modules` below that version has no knowledge of `event_deltas`. The other likely explanation lies with the organization: session streaming is not enabled for it, which shows up as an `event_start` that never comes. Only the streaming is lost, and the rest keeps functioning. This diagnosis belongs to the Chat SDK × Claude Managed Agents quickstart, found at `managed-agents/chat-sdk` in anthropics/claude-quickstarts.